**A Developer-only user can still pick Admin (Claude Platform on AWS)**

You meant a contractor to sign in to the Claude Console as Developer, yet Admin remains selectable. On Claude Platform on AWS, check every IAM statement that applies to the contractor's principal. One that allows the sign-in permission `AssumeConsole` without the role condition, including a broad allow such as `aws-external-anthropic:*`, opens both roles. Remove those grants and keep `AssumeConsole` in a single kind of statement: one with a condition on `aws-external-anthropic:Capability`, whose value is `developer` here and `admin` for administrators.